**Higher profitability without cutting innovation**

Reaching profitability at scale that once looked unrealistic, without giving up heavy investment in product innovation, is what one CEO says AI agents now make possible. He tied the prospect especially to agents becoming smarter and more autonomous. The argument comes from Wain Kellum, whose digital asset management company Canto runs its own agents on Claude. He made the case in a "Voice of the CEO" interview with Anthropic while explaining how he judged whether Canto's transformation was working.